An onboarding specialist asks a question about customer activity in chat, likes the answer, and wants it as a permanent dashboard. His engineering manager objects that the dashboard might count things differently from the chat answer.

Orderful, an EDI platform that connects companies with their trading partners, handles both kinds of work through Claude Tag, which is Claude working in Slack. According to Anthropic's Claude Tag guide for startups (November 13, 2026), self-serve analytics at Orderful spans conversational analytics and full data builds. Anyone there can go from a question in Slack to a dashboard merged to production.

The guide names the key piece as a semantic layer, which encodes agreed definitions and metrics. Because of it, every answer and every build uses the same definitions. That speaks to the manager's objection, since a chat reply and a dashboard at Orderful rest on one set of agreed terms.